# Questions and answers on field rules in the Claude Managed Agents API

These answers concern types in the beta Claude Managed Agents API.

**Does the `write` tool append to a file?**
No. The `write` tool of the `agent_toolset_20260401` toolset overwrites, writing the entire file contents. In `BetaManagedAgentsAgentToolset20260401WriteInput`, the string `content` is the full text to write and the string `file_path` is the path of the target file.

**Which parts of a custom tool's input schema can be left out?**
In `BetaManagedAgentsCustomToolInputSchema`, the JSON Schema for custom tool input parameters, the `properties` map and the `required` array of strings are each optional or null. The remaining field is `type`, whose value is `"object"`.

**How is one MCP (Model Context Protocol) tool given settings that differ from the defaults?**
`BetaManagedAgentsMCPToolConfigParams` is the override for a specific MCP tool. Its `name` is required and must be between 1 and 128 characters long. The optional `enabled` and `permission_policy` fields each override the `default_config` setting for that tool. This example, with an illustrative tool name, disables one tool:

```json
{
  "name": "delete_record",
  "enabled": false
}
```

**What does a response show for the principal that an agent's runs execute as?**
Responses use `BetaManagedAgentsExecutionIdentity`, which has two possible types. One is `BetaManagedAgentsServiceAccountExecutionIdentity`, and the other is `BetaManagedAgentsAWSRoleExecutionIdentity`.